When a buyer gives work to one supplier or splits it, the claude-for-manufacturing plugin from Anthropic keeps the winning terms on the selection record, its record of the buyer's decision. For each winning bid it stores `bid_ref`, `supplier_id` and `supplier_name`, then `breaks` with quantity, uom, unit_price and currency copied as on the bid, plus `tooling_price`, `lead_time_production`, `validity_until` and `approval_status`. All of this sits in the `awarded` list. The supplier-bid contract makes that list required for the `decision` values `award` and `split_award`, not for `no_award` or `rebid`.